A platform administrator at an engineering firm wants certain Claude Code behavior fixed for all staff. So far she has committed a settings file to each repository, but developers override it with their own local files.

Managed settings fit this need. An organization deploys them through a `managed-settings.json` file, an MDM policy or server-managed settings, and they sit at the top of Claude Code's precedence order. Nothing in a developer's own settings files overrides a managed key, and neither does JSON passed with `--settings`.

She should plan for two exceptions. First, a flag such as `--model` can change some managed keys for a single session. Second, for a few security-sensitive keys, Claude Code honors a stricter value from a lower level over the managed value. Developers can confirm the policy arrived by checking the `Setting sources` line in `/status`.